`tabs` and `state_changes` work differently in a `browser_state` block, the tab and side-effect report of the Claude API's browser use tool (`browser_toolset_20260801`). `tabs` is a full inventory, but `state_changes` is not an inventory of downloads in progress. Each download event is reported once, and a download that is still running is not listed again on later results. A single block holds at most one entry for any `download_id`, the identifier the application assigns. A download that both starts and finishes during one call is therefore reported with `download_completed` alone.